# When Bytes Run Out Before Requests Do: Splitting an Image-Heavy Message Batch

A museum wants Claude to caption its digitized collection using the Message Batches API, which runs Messages requests asynchronously. The job has 30,000 vision requests averaging 20 KB each, plus 5,000 text-only requests of about 2 KB that summarize catalog notes.

**Check both caps.** A Message Batch is limited to 100,000 Message requests or 256 MB, whichever is reached first.

- Count: 35,000 requests, far below 100,000.
- Size: 30,000 × 20 KB ≈ 600 MB, plus 5,000 × 2 KB ≈ 10 MB, for roughly 610 MB.

Size is the binding limit. Dividing 610 MB by 256 MB gives about 2.4, so the job needs at least three batches, each near 203 MB if split evenly.

**Decide how to group.** The text requests need no batch of their own. Each request is processed independently, so vision and text requests can be mixed freely, and the small ones can be spread across the three batches.

**Consider rate limits before submitting.** They apply both to HTTP requests sent to the Batches API and to the number of requests within a batch that are waiting to be processed.

**Estimate the wait.** Most batches complete within 1 hour, since the system processes each as quickly as it can. Any batch still unfinished after 24 hours expires. Processing might slow with current demand and the museum's own request volume, in which case more requests could hit that 24-hour expiry.